**`message.Content`**

`message.Content` holds the blocks of a Claude API response in the Anthropic C# SDK, where `message` is the result of awaiting `client.Messages.Create` on an `AnthropicClient` with a `MessageCreateParams` object. Code reaches the text by iterating over those blocks and calling `TryPickText` on each one. When the call succeeds, the `out` variable is the text block, and its `Text` property has the words.

```csharp
var message = await client.Messages.Create(parameters);

foreach (var block in message.Content)
{
    if (block.TryPickText(out var textBlock))
    {
        Console.WriteLine(textBlock.Text);
    }
}
```